**Auditing the models behind a budgeted session**

A session budget in Claude Managed Agents (beta) is a dollar cap checked against list cost, which is the session's consumption priced at public list rates. Since prices attach to models, the useful audit question is which models a session can call and how each one is priced.

**How the total is built.** In a multiagent session, the platform prices each thread at the rates of the model that actually served it. When the agent consults an advisor, the consultation is priced at the advisor model's rates. Every one of these amounts is added to the same total and counted against the one shared budget.

**What is checked at creation.** Walk through three locations before calling create with a `budget`:

1. The agent that the session runs.
2. Each agent in the `predefined_agents` list under `subagents` or `workflows`. Java and PHP call the list `predefinedAgents`; C# and Go call it `PredefinedAgents`.
3. The advisor named in the agent's multiagent configuration.

If a model in any of the three has no public list price, the create request fails with a 400 error stating that no list price is available for the model.

**What can happen later.** A session that was created successfully may still come to include usage from a model without a list price. From then on the budget cannot measure spend, and the session can pause with a `stop_reason` of `budget_reached`. Changing the cap is rejected in this state. Removing the budget resumes the session, as in this Python call:

```python
unbudgeted_session = client.beta.sessions.update(session.id, budget=None)
```

Removal is one-way for a session, so it runs uncapped from that point.